A museum's web developer extracts names from exhibit texts and keeps getting inconsistent categories: "person" in one reply, "Human" in another. A fixed schema solves it. The Claude Cookbook guide "Knowledge graph construction with Claude" defines three Pydantic models for structured outputs in the Anthropic Python SDK and limits the entity type to five values with `Literal`:

```python
EntityType = Literal["PERSON", "ORGANIZATION", "LOCATION", "EVENT", "ARTIFACT"]

class Entity(BaseModel):
    name: str
    type: EntityType
    description: str

class Relation(BaseModel):
    source: str
    predicate: str
    target: str

class ExtractedGraph(BaseModel):
    entities: list[Entity]
    relations: list[Relation]
```

`ExtractedGraph` is passed as `output_format` to `client.messages.parse()`, which the guide runs on `claude-haiku-5-5`. Since the response is guaranteed to validate against the schema, every entity's type is one of those five labels.